Halfway through a refactor, a game developer watched Claude head toward the wrong module. He also had a second request in mind and did not want to wait for the current work to finish before typing it.

Claude Code handled these needs in two releases. Version 0.2.75 let users hit Enter to queue additional messages while Claude is working, which covers the second request: he types it, presses Enter, and it joins the queue. Version 0.2.108 went further and let users send messages to Claude while it works in order to steer Claude in real time. On 0.2.108 or later, he can type a correction about the module mid-task and send it, redirecting the work as it happens.